**`text` followed by `tool_use` in one assistant message**

A `text` block often opens a Claude Messages API assistant message that calls a tool, and the `tool_use` block (the call itself) comes after it:

```json
{
  "role": "assistant",
  "content": [
    {
      "type": "text",
      "text": "I'll help you check the current weather and time in San Francisco."
    },
    {
      "type": "tool_use",
      "id": "toolu_01A09q90qw90lq917835lq9",
      "name": "get_weather",
      "input": { "location": "San Francisco, CA" }
    }
  ]
}
```

The opening remark helps users understand what Claude is doing and gives the exchange a conversational feel. Forced tool use, on models that accept it such as Claude Opus 5, is the exception: that response starts with the `tool_use` block.